**I do most of my spreadsheet work on an iPad. Why can't I get Claude for Excel going there? Did I miss a setting?**

You haven't missed anything, because the add-in does not run on Excel on iPad. Claude for Excel requires support for SharedRuntime, a capability that the Excel version hosting the add-in has to supply, and iPad does not provide it. To use Claude with your workbooks, switch to a supported version: Excel on the web, Excel on Windows with a Microsoft 365 subscription at build 16.0.13127.20296 or later, or Excel on Mac version 16.46 or later (build 21011600 or later) on macOS 13.3 or later.